An engineering lead, an Owner on a Claude Team plan, pointed a custom connector at `https://api.githubcopilot.com/mcp/x/issues` so Claude would see only issue tools. She entered just a client ID, and sign-in fails for everyone.

GitHub doesn't issue a token without the client secret. A toolset URL like this one, or a GitHub MCP (Model Context Protocol) server URL ending in `/readonly`, needs her own GitHub App:

1. Register a GitHub App in GitHub's developer settings with the callback URL `https://claude.ai/api/mcp/auth_callback`.
2. Generate a client secret and copy it with the client ID.
3. Install the App on each GitHub organization or account whose repositories people need. An organization install needs approval from one of that organization's admins.
4. In the **Add custom connector** dialog, under **OAuth client**, choose the option for your own OAuth client and enter both values.